**My tool-calling loop runs on the Claude Messages API, and all I want to display is what Claude notes between one tool call and the next. Are thinking titles the feature for that?**

Progress updates are the better match when the notes between tool calls are all you want. Thinking titles do a different job: they're short status lines streamed while Claude thinks, enabled in beta with `thinking.display` set to `"titles"` and the `thinking-display-titles-2026-12-01` header.

A third option, the thinking summary, is the one to pick if you later decide to show users Claude's reasoning. Note that summaries and titles exclude each other within a request. Titles occupy the spot in each thinking block where the summary would go, so you receive one or the other.